To disable Claude.ai sign-in in Claude Desktop, an administrator uses a true-or-false managed setting that first shipped in v1.3834.0 on 2026-04-21. The key's name contains no mention of sign-in and refers to a deployment mode chooser instead. In a plist or registry deployment through MDM, the boolean to set is `disableDeploymentModeChooser`.